Both `/claude-api latency-optimize` and the Claude Cookbook latency optimization notebook deal with latency, the time a model takes to process a prompt and generate an output, but they work on different subjects. The command, part of the Claude API skill and run in Claude Code, targets the developer's own application:

```
/claude-api latency-optimize
```

The notebook, at https://platform.claude.com/cookbook/latency-optimization-latency-optimization, is a worked example to follow, built around a sample agent.